Skills in the Claude for Manufacturing plugin must say in their own output which inputs were read and which were inferred. A skill cannot report that difference unless the data handed to it preserves it. For that reason the plugin's handoff contracts, published in anthropics/claude-plugins-official, treat knowing read from inferred as something the consuming skill is entitled to, under the rule that every derived field carries its provenance.